**FAQ: versions of the `anthropic` crate and where to look things up**

**Is code written against 0.1 safe on 0.2?**
Not necessarily. Anthropic's Rust SDK for the Claude API is a beta, and a minor release is allowed to change its interface.

**How do I check which methods exist in the version I installed?**
Open the crate's own files. After installation they are under `~/.cargo/registry/src/`, where `api.md` names every method and the `examples/` directory holds complete programs.

**What about subjects such as timeouts?**
Those are covered at `https://platform.claude.com/docs/en/cli-sdks-libraries/sdks/rust.md`.

**A snippet I found doesn't resemble the SDK's interface. Why?**
It may target the 0.0.x line. Those versions belong to a community crate with a different interface, and the official SDK begins at 0.1.0.

**My own project ended up on 0.0.x. What went wrong?**
`cargo add` chose it because the toolchain or the project's `rust-version` is too old. The official SDK needs Rust 1.94.1 or later, plus a C compiler. Remove the dependency, bring the outdated item up to date, and then add it back:

```bash
cargo remove anthropic
# update the toolchain or rust-version here
cargo add anthropic
```

**Is anything else required before the first call?**
An async runtime, since the SDK has no synchronous interface: `cargo add tokio --features macros,rt-multi-thread`.